**Q: A coworker told me Zoom refresh tokens always last exactly 90 days, so we could hardcode that number. True?**

No. The Zoom plugin's zoom-oauth skill says the lifetime of a refresh token, the token used to obtain new access tokens, can vary. About 90 days is common for some user-based flows, which makes it a typical figure and not a fixed rule. The skill advises treating the lifetime as configuration or behavior that can change. Its recommended approach is to rely on runtime errors together with a re-authorization fallback. For the user authorization flow, that fallback means redirecting the user to the authorization URL to restart the flow once the refresh token has expired.